**Q: Is the GitHub account restriction in Claude Code on the web already active on our Enterprise plan? I assumed it's on by default.**

No, it is off by default. The setting that limits which GitHub organizations and personal accounts can be linked to a Claude organization has to be switched on by an Owner, whether the plan is Team or Enterprise. The Owner turns it on under Organization settings > Git providers. With it, the Owner chooses the GitHub organizations and personal accounts that are permitted, so only those allowed accounts get linked for Claude Code on the web. Anthropic announced the setting on December 1, 2026, and points to the Claude Code release notes for more details.